**Isolating the browser has a side effect on file handling**

Once a browser moves into its own container, the rules for remote and hosted browsers govern it, even though you operate that container yourself. The toolset code did not move with it. In Claude's beta browser toolset for Python and TypeScript, the toolset runs in the same process as the code that calls the API, and so it sees a different filesystem than the browser does. This holds for both ways of executing it: the SDK's tool runner and `tool_result`, which TypeScript names `toolResult`.